# Choosing a plugin source for a Claude Code marketplace entry

Every plugin entry in a Claude Code marketplace's `marketplace.json` has a `source` that says where Claude Code gets the plugin. The right type follows from where the plugin's files exist.

**The plugin is an npm package.** Choose `npm`. Set `package` to a registry name (`@<SCOPE>/<NAME>`), a name with its version (`@<SCOPE>/<NAME>@2.0.0`), or an `https` link to the tarball. The type also takes `version`, plus `registry` for a package that the default registry doesn't host.

**The plugin is in a git repository or a marketplace folder.** Don't route it through `npm`. A `package` value that is a git address, a folder or `file:` path, or an `npm:` alias fails a check that runs before any download, and the error message gives the value and why it was refused. Pick `github`, `url`, or `git-subdir` for a repository and a relative path for a folder in the marketplace. Where an alias was intended, write the package's real name.

**The plugin is a hosted zip file.** Choose `archive` and put the address in `url`. It has to be `https://`, and loopback, link-local, and cloud-metadata hosts are off limits. The plugin root can sit at the zip's top level or one directory below it.

**A local tool generates the plugin.** Choose `command`. It suits a program on the user's machine that produces the plugin directory, for instance an IDE rendering its plugin for whichever toolchain the user picked. Claude Code runs the command at install and update time and once per session, so changed output reaches users without a reinstall. Before depending on this type, check with the organization's administrators, who can switch command sources off with the `disableCommandPluginSources` setting.